Existing artifacts turn off without being deleted, and local scheduled tasks need members' approval again, after a Claude Enterprise organization leaves the chat-only HIPAA configuration. In Organization settings, an Owner re-accepts the Artifacts notice and can re-enable Ask your org and interactive content under Capabilities > Data sources, connectors in artifacts under Capabilities > Visuals, and Computer access under Capabilities > Remote sessions. Cloud session sharing returns under Data and privacy > Sharing, Claude for Microsoft 365's "Let Claude work across apps" under Office Agents, and Claude Design and Claude Science on their own pages. This follows applying the unified HIPAA configuration.